The choose-zoom-approach skill is one of the skills in the partner-built Zoom plugin, which lives in Anthropic's knowledge-work-plugins GitHub repository. Its job is to help choose the right Zoom architecture for a use case. The options it weighs are REST API, Webhooks, WebSockets, Meeting SDK, Video SDK, Zoom Apps SDK, Zoom MCP, Phone, Contact Center, or a hybrid approach. Its frontmatter marks it as not invocable by the user:

```yaml
name: choose-zoom-approach
user-invocable: false
```